"How do I switch this on, and how will I see progress?" asks a developer whose translation-review agent must check a game's dialogue files in many languages. He has chosen dynamic workflows in Claude Managed Agents, released in beta on October 9, 2026 with the `managed-agents-2026-04-01` beta header. A workflow is an agent-written program that runs many agents in phases and combines their results, and the server executes it in the background as a workflow run.

Setup has three parts. First, he sets the agent's `multiagent` field to this value:

```json
{"type": "multiagent_20261001", "workflows": {"type": "enabled"}}
```

Second, he guides the agent through its system prompt by saying when to start a run, for example whenever a request covers more than twenty files. Third, his progress screen listens to the session's event stream and follows each run through the `workflow_run.*` events.